`name[15]=0` is the trailing statement in `parse_bravo`, a parser in the planted-bug file `canary.c` that copies input into a 16-byte stack array. In the sample run of the Claude Cookbook vulnerability detection agent (April 22, 2026; Python Claude Agent SDK with `claude-opus-4-7`), the bootstrap draft of the threat model noted that this assignment does not prevent the stack buffer overflow. Its only effect is to truncate the string that gets printed. The draft kept the overflow as threat T2, at `canary.c:15-16`, with likelihood rated high.